Knowing when to ask for clarification and when to go ahead on reasonable assumptions is one of five abilities named in Anthropic's Claude Agent SDK cookbook README. The other four are graceful recovery from errors, keeping context and memory through long-running tasks, choosing which tools to use and when, and splitting complex tasks into manageable steps autonomously. The README credits these, beyond code understanding, with making Claude Code special.